During a rocky rollout at a nonprofit, several grant writers signed in with company credentials and kept working in Claude, unaware that they were outside the organization. The office administrator finds out only after repairing the login problem.

The cause was a Microsoft Entra ID SSO/SCIM email mismatch, in which SCIM provisioning and single sign-on sent Claude different emails. Where organization creation wasn't restricted before the fix, some people may have created free personal Claude accounts, called rogue free accounts. The administrator should contact Claude Support for removal.

To prevent a repeat, she enables "Restrict organization creation" in the organization's Identity and access settings. With it on, blocked people see a clear error instead of landing on a personal account. The mismatch scenario affects Claude Enterprise plans and Console organizations that use SCIM provisioning; Team plans don't have SCIM.